Wei, a backend developer, suspects the company's token script isn't running on his machine. Before filing a ticket, he starts digging through folders and file permissions by hand.

Claude Code can tell him directly. When an organization manages Claude Code in the terminal from the Enterprise Admin Console, Claude Code checks two administrator-provided scripts before running them: the **Helper script** from the **Connection** page and the **OTLP headers helper script** from the **Telemetry & updates** page. To learn why either one didn't run, Wei enters this command in Claude Code:

```
/status
```

The reason matters in both cases. A **Helper script** that fails the checks means Claude Code skips the organization's gateway or base URL, and a headers script that doesn't run means telemetry goes out without its headers.